**Q: Currently on Claude Opus 4.7 and preparing for Claude Opus 5.6. What's the safe way to give the model new instructions mid-chat, and can I ship that change early?**

On Claude Opus 5.6, append a message with `role: "system"` to the conversation, provided your platform supports these messages. Rewriting the top-level `system` prompt can fail the prefix check, in which the Claude API confirms that the system prompt, tools, and messages before a returned thinking block are unchanged. Appending avoids that 400 error and also keeps your prompt cache hits.

Don't ship it early, though. Claude Opus 4.7 doesn't support `role: "system"` messages, and neither do Claude Opus 4.6, 4.5, 4.1, or Claude Sonnet 5. On those models, make the change at the moment you switch to Claude Opus 5.6.